**Lowering the cost of a tool-using agent**

When the bill is the main problem with a Claude agent that calls tools through the Messages API, there are three things to do. Find out how many input tokens every request carries by measuring them. Put the tool definitions, the descriptions of the tools that Claude can call, in the cache. Adopt the feature named programmatic tool calling. A developer whose concern is spending should reach for these measures ahead of fixes meant for other problems, such as streaming.